Claude Opus 5.5 can be tried on one's own work with a simple trial that Anthropic suggests. The user picks something normally split across several requests, like a research memo, a variance analysis, or a deck built from an existing doc. The files and a description of the finished result go to Opus 5.5 in one message, with effort left at Medium, its default. The user then compares the result with what other models usually deliver.